A tool call refused at `PreToolUse` in Claude Code can come with a hook error like one of these:

```text
MCP tool "security_scan" on server "my_server" gave no answer that could be read, because a message from the server was too large, so this hook gave no verdict. If this keeps happening, the tool must send a smaller answer.
MCP tool "security_scan" on server "my_server" answered without its text, which happens when a result is too large, so this hook gave no verdict. If this keeps happening, the tool must send a smaller answer.
```

Both messages come from an MCP tool hook whose tool's answer Claude Code couldn't read. Refusal is the `PreToolUse` outcome. Elsewhere, including `UserPromptSubmit`, `PostToolUse`, and `Stop`, the same error doesn't block.